**Following a service account from creation to archival**

You can reconstruct a service account's history by matching its tagged ID, a value like "svac_..." stored in `service_account_id`, across records from the Claude API endpoint `GET /v1/compliance/activities`. That field is present on each of the three lifecycle records. A new account is logged as `platform_service_account_created`, a later change as `platform_service_account_updated`, and archiving as `platform_service_account_archived`.